MVB Bank's loan operations ran on manual effort before the bank automated them with Claude. Staff went through loan files by hand, pulled out the figures that each process needed, and keyed them into the bank's systems. Accuracy mattered on every entry: Anthropic's case study on MVB Bank notes that each figure had to be right, or the bank risked questions from regulators.